Claude Slides, the feature that builds an editable slide deck beside a conversation with Claude, takes its images from you. Logos, product shots and photos get into a deck in one of two ways: you attach them in the conversation so that Claude can use them, or you drop them onto a slide yourself. Supplying the files matters because Claude may not be able to find or create photos for you.